Seeing which code the agents have covered in a Claude Security scan is a matter of reading dots: strong ones have been read, faint ones have not, orange ones are being read at the moment, and blue marks files under search. Agents show as `✻`, leads (spots reported by a researcher agent) as `◆`, and candidates (possible flaws that verifiers vote on) as a ring or a label carrying an ID. The dots are grouped into one tile per file, sized by length, or one per folder when the repository is very large. This display is the map in `claude-security --tui`.